**What is an "XML format indicator" in a Claude prompt?**

*Someone suggested I use XML format indicators to get paragraph-style answers out of Claude. I'm new to prompting and don't know the term. What does it look like in practice?*

It is an XML tag that you ask Claude to write part of its response inside, with a tag name that describes the format you want. For prose, the instruction looks like this:

```text
Write the prose sections of your response in <smoothly_flowing_prose_paragraphs> tags.
```

This is one of a few particularly effective ways to steer output formatting on current Claude models, which include Claude 4.6 and later models and Claude Haiku 4.5. Other options are telling Claude what to do instead of what not to do, matching your prompt's style to the output you want, and writing a detailed formatting prompt.